**Warning users when they call a retiring MCP feature**

Mei maintains a Tier 1 Model Context Protocol (MCP) SDK for Python. A user reports that his service called a soon-to-be-retired capability for months and nothing in its output ever told him.

The MCP feature lifecycle policy addresses this gap. Tier 1 SDKs should emit a runtime warning when a deprecated feature is exercised, using the language's idiomatic mechanism. Examples are Python's `DeprecationWarning`, Node.js's `process.emitWarning`, or a configurable logger. For Mei, that means emitting `DeprecationWarning` when the deprecated code path runs. The expectation applies once the revision in which the feature becomes Deprecated is released as Current.

The runtime warning is a "should", while marking the API surface deprecated in the next release is a "must". A Tier 1 SDK that consistently fails to surface a Deprecated feature is subject to tier relegation.